A backend engineer at a logistics company has written a small internal proxy so that all AI traffic passes through one service. She wants her team's Claude Code sessions to use it, and she asks which request format the proxy has to speak.

An LLM gateway sits between Claude Code and the model provider, and it must expose at least one API format that Claude Code supports. If she builds an Anthropic-format gateway, the format to implement is the Messages API. Claude Code selects it through `ANTHROPIC_BASE_URL` and calls `/v1/messages`. The `/v1/messages/count_tokens` endpoint is optional; when it is missing, Claude Code estimates context usage from character counts.

Her proxy must pass the `anthropic-beta` and `anthropic-version` request headers through unchanged, and also `Authorization` when a claude.ai login authenticates the request to Anthropic. The alternatives are Amazon Bedrock InvokeModel and Google Cloud's Agent Platform rawPredict.